When web search comes back with no results and web fetch returns no pages in Claude Managed Agents (beta), check the environment's networking. Under `limited` networking with no hosts listed, that outcome is expected. Running outside the sandbox does not exempt the two tools from the host list. The fix is to add the hosts that the agent needs to `allowed_hosts`, which is named `AllowedHosts` in the C# and Go SDKs and `allowedHosts` in the Java and PHP SDKs.